A pub quiz app generates a "recent events" round, and the developer runs it on Claude Haiku 5.5. She wants questions about September 2026 and needs to know how recent the model's knowledge is.

The figure to check is the reliable knowledge cutoff, the date through which a model's knowledge is most extensive and reliable. For Claude Haiku 5.5 it is June 2026, and its training data cutoff is June 2026 as well. September 2026 falls after both dates, so she would supply those events in the prompt.

Moving to Claude Fable 5.2 would not extend the date, because its reliable knowledge cutoff is also June 2026. Claude Opus 5.6 and Claude Sonnet 5.6 reach further, each with a reliable knowledge cutoff of October 2026.